**Keeping `allowed_hosts` narrow**

`allowed_hosts` lists where Claude Code's self-hosted Agent Proxy may send the secret of one entry in its secrets file. Give every entry the narrowest list it needs. A wildcard covering all of AWS also covers endpoints that other AWS customers run, such as their API Gateway or S3 website hosts. Naming an exact host doesn't guarantee a single owner either: on `storage.googleapis.com`, anyone can own a bucket.